Skill 8 (Integration and Synthesis), the last individual skill in the Bio-Research plugin's scientific-problem-selection skill, follows a workflow of four phases. Phase 1 gathers the outputs of the earlier skills. Phase 2 creates a narrative arc for the project. Phase 3 prepares communication formats. Phase 4 writes an integration document, a complete project plan that integrates all the skills.